A genealogy service plans to have Claude transcribe family-tree entries into desktop software for many customers. The quickest setup is a spare office PC that has saved logins, a mapped shared drive, and the agent script all on it.

With the computer toolset in the Claude Python and TypeScript SDKs (beta), the developer supplies the desktop, so isolating it is the developer's job. For anything other than a throwaway machine, the desktop should meet these conditions:

- It runs in a dedicated container or VM for each session, with minimal privileges.
- It holds no credentials.
- It has no host mounts.
- Only the applications the task needs are installed, here the family-tree program.

The code that calls the Claude API runs outside that container or VM. The reason is that screen content steers Claude's next action, and a page or notification can attempt to trigger an action with real effects.